**Q: I typed `/remote-control my-laptop` in Claude Code to name the session, and Claude answered as if I'd sent it a message. What happened?**

It did receive a message. Claude Code 2.1.347 (December 14, 2026) changed what the text after `/remote-control` means. The command `/remote-control <message>` turns Remote Control on and sends that message to Claude. Naming a session is the job of `/rename`. The same release also made `/remote-control off` turn Remote Control off.

```
/remote-control check why the build fails
/remote-control off
```

The first line enables Remote Control and gives Claude the request, and the second disables it. For the name you wanted, use `/rename` instead.